**Q: Why would anyone rename a Claude deployment in Microsoft Foundry? The default name seems fine.**

For a single deployment it often is. A deployment, the model instance you call through the API, takes its model ID as its default name, such as `claude-haiku-5-5`. Custom names help when you want separate deployments to manage different configurations, versions, or rate limits. You create them in the Foundry portal, and a name cannot be changed after creation.

Whatever you pick is what requests must carry in `model`. With an `AnthropicFoundry` client in Python and a Claude Haiku 5.5 deployment named `haiku-staging`:

```python
message = client.messages.create(
    model="haiku-staging",
    max_tokens=1024,
    messages=[{"role": "user", "content": "Hello!"}],
)
```